**What is the Profound plugin in the Claude marketplace for?**

Profound is a plugin listed in the Claude marketplace, and its listing gives its purpose in one line: "Pull Profound Visibility, Citation, & AI Bot Visit Data." The listing says the plugin gives you access to all of your Profound data directly from Claude, and it names three kinds of data: visibility, citations and AI bot traffic. In practice, a person who has data in Profound can reach it from inside Claude. The listing page includes an "Add to Claude" link.